Missing traces are the expected default when OpenTelemetry's `HTTPXClientInstrumentor` is used with the Anthropic Python SDK. The instrumentor patches `httpx`, while the SDK sends requests through `httpx2`, an API-compatible fork. Sentry's `httpx` integration and the mocking tools `respx` and `pytest-httpx` have the same blind spot. The remedy is one call at startup, made before anything has imported `httpx`: `httpx2.alias_httpx()`. Its effect is process-wide, so `import httpx` resolves to `httpx2` for all code in that process.

```python
import httpx2

httpx2.alias_httpx()

import httpx  # now resolves to httpx2
```